**Glossary: credentials and headers around an MCP tunnel on Claude Platform**

An MCP tunnel (research preview on the Claude API) connects a Claude Platform workspace to private Model Context Protocol (MCP) servers through a proxy that runs in your network. Several secrets and headers are involved, and each does a different job.

**Tunnel token and TLS private keys.** Your organization secures both, and both are high-value secrets. An attacker who obtains the tunnel token and one TLS private key could impersonate your proxy and read MCP request payloads. If you suspect a breach, notifying Anthropic is your responsibility.

**Workload Identity Federation token.** For a Messages API call to a tunneled server, this token must be for the workspace where the tunnel was created, with the `workspace:inference` or `workspace:developer` scope. The `workspace:manage_tunnels` scope does not open the Messages API.

**CLI sign-in token.** The Messages API accepts one when it is for the tunnel's workspace.

**Developer API key.** A key scoped to the tunnel's workspace is accepted. A key scoped to the organization is accepted when the `anthropic-workspace-id` header is set to that workspace.

**Upstream server credential.** The tunnel carries encrypted traffic to the MCP server but never authenticates to it. An OAuth or bearer token that the server requires is supplied the way it would be for any other MCP server, which in the MCP connector means `authorization_token`. Your organization configures OAuth on each server.

**Beta header values.** The Messages API call sends an MCP connector beta, such as `mcp-client-2025-11-20`, in `anthropic-beta`. The value `mcp-tunnels-2026-06-22` is a separate beta that belongs to the Tunnels API.